**Q: We're building a session bot on the Zoom Video SDK for Linux, and it has to record, broadcast live and produce text from speech. Where does each of those get switched on?**

Three separate helpers handle them, each obtained from the `IZoomVideoSDK` object. As the Zoom plugin's video-sdk skill lists them, recording starts with `getRecordingHelper()->startCloudRecording()`, a live stream with `getLiveStreamHelper()->startLiveStream()`, and transcription with `getLiveTranscriptionHelper()->startLiveTranscription()`. The recording helper controls cloud recording, the live stream helper does RTMP streaming, and the transcription helper provides real-time speech-to-text. The skill's samples check permission first, using `canStartRecording()`, `canStartLiveStream()` and `canStartLiveTranscription()` respectively.

```cpp
sdk->getRecordingHelper()->startCloudRecording();
sdk->getLiveStreamHelper()->startLiveStream("rtmp://...", "stream-key", "broadcast-url");
sdk->getLiveTranscriptionHelper()->startLiveTranscription();
```